**Advance warning before a Claude Enterprise domain claim**

A forewarning to members is the admin's job ahead of a Claude Enterprise domain claim, the irreversible step that moves accounts on the company's email domain into the organization. It goes to people who already hold personal Claude accounts on that domain, and it should reach them before the claim is initiated. The aim is that nobody discovers the change only after their old account is gone, since the personal account is deactivated in every case.